**The long prompt problem**

The long prompt problem is a pitfall for developers using the Claude API: when a prompt carries many specific constraints, Claude might still violate some of them, even if every rule is clearly stated. Consider a request for a technical article that must not mention being written by an AI, must avoid emojis, must skip clichéd or overly casual language, and must keep a professional, technical tone. The article that comes back may still contain emojis, mention AI authorship, or sound unprofessional.